**The `anthropic-user-profile-id` header on List Review Cases**

The `anthropic-user-profile-id` header cannot be sent by itself to the Claude API's beta List Review Cases endpoint, `GET /v1/compliance/review/cases`. When a request carries that header and lacks the `user_profile_id` query parameter, the API responds with a 400 error. Filtering compliance review cases by user profile is done through the query parameter, which returns cases where a flagged message belongs to the given profile.

```
GET /v1/compliance/review/cases?user_profile_id=<profile id>
```